# Design note: gating a marketplace release on archive validation

**Goal.** Our Claude Enterprise team wants a build step that stops a plugin marketplace (the directory described by `marketplace.json`) from shipping when it would not synchronize into claude.ai. The step posts a `.zip` to the Claude API's Validate Plugin Marketplace Archive endpoint, `POST /v1/organizations/plugin_marketplaces/validate_archive`. The design would not carry over to a Claude Platform (Claude Console) organization or one with HIPAA readiness enabled, because neither has the Plugins API.

**Decision 1: treat a non-200 status as a failed request.** Besides its own codes, `unsupported_charset` and `sandbox_egress_restricted`, the endpoint may return any of the Claude API's general HTTP errors, so the handler needs a default branch.

**Decision 2: pass or fail on `valid`.** A successful 200 response may contain `"valid": false`, so a gate that looks only at the status would let a broken marketplace through.

**Decision 3: print each skipped plugin.** Entries in `plugin_errors` have three fields, `error`, `error_code` and `name`. We branch on `error_code`, for example `marketplace_sync_plugin_missing_manifest`, and show `error` to the author. Some codes, such as `marketplace_host_timeout`, call for trying again later, and more codes may be added.

**Decision 4: show warnings without blocking.** A `plugin_warnings` entry has a `name` plus a `warnings` array of objects with `error_code` and `message`. A code like `marketplace_sync_zipball_symlink_dangling` goes to the log, since warnings leave `valid` unchanged.

With the 200 body saved as `report.json`, the step runs:

```bash
jq -r '.plugin_errors[] | "\(.name): \(.error_code) \(.error)"' report.json
jq -r '.plugin_warnings[] | .name as $n | .warnings[] | "\($n): \(.error_code) \(.message)"' report.json
jq -e '.valid' report.json
```

**Known limit.** Plugin sources outside the marketplace are fetched anonymously from GitHub, so private ones appear as not found or as needing a sign-in.